Update a Credential, a beta endpoint of the Claude API, can be called with curl to change a vault credential's name and metadata. The call below passes the vault and credential IDs in the path and sends the `managed-agents-2026-04-01` beta header. An optional `anthropic-workspace-id` header is accepted as well.

```bash
curl https://api.anthropic.com/v1/vaults/$VAULT_ID/credentials/$CREDENTIAL_ID \
    -H 'Content-Type: application/json' \
    -H 'anthropic-version: 2026-10-21' \
    -H 'anthropic-beta: managed-agents-2026-04-01' \
    -H "Authorization: Bearer $ANTHROPIC_API_KEY" \
    -d '{
          "display_name": "Example credential",
          "metadata": {
            "environment": "production"
          }
        }'
```